# What a computer use session log should record

Your application executes every action that Claude requests through the computer use tool, so the record of a session is yours to build. This passage assumes Claude Opus 5.6 with the `computer_toolset_20260801` toolset and a Python agent loop.

The tool is client-side. Screenshots, mouse actions, keyboard inputs, and any files involved are captured and stored in your environment, and Anthropic does not store them for you. Because you control that storage, computer use is eligible for zero data retention (ZDR), subject to restrictions on Covered Models. The API call is a separate matter: Anthropic processes screenshot images and action requests in real time, under the API and data retention policy.

A minimal action logger looks like this:

```python
import logging


def log_action(action_type, params, result):
    logging.info(f"Action: {action_type}, Params: {params}, Result: {result}")
```

Someone has to read the output of `log_action`. Computer use actions and logs should always be reviewed and verified, partly because jailbreaks and prompt injection can reach the model through instructions embedded in a webpage or an image. Logging does not replace security precautions, and it does not replace human oversight for tasks that need perfect precision or sensitive user information.

Reasoning is worth saving beside each action. Claude Opus 5.6, like other models using this tool, might err or hallucinate when producing coordinates, and summarized thinking helps explain such a miss. That text is omitted by default on models that support the toolset; it appears once `display: "summarized"` is set on the thinking configuration.

Token counts complete the record. Each response's `usage` gives the exact count for the request, which you can compare with an advance estimate from the token counting endpoint.